**Are rate limits reported per org or per workspace?**

*Chasing a throughput question across several teams. Does Anthropic's API give me one set of rate limits, or can I see them broken out?*

Both views exist, as two separate lists in the Admin API. `GET /v1/organizations/rate_limits` covers the whole organization, and `GET /v1/organizations/workspaces/{id}/rate_limits` covers the one workspace whose ID is in the path. The `ant` CLI mirrors the split:

```bash
ant beta:organization:rate-limits list
ant beta:organization:workspaces:rate-limits list
```

Both lists are paginated, so page through them instead of assuming that one response holds everything. On API version `2026-10-21`, neither response includes the old `group_type` field, and no error reports its absence. Read `group.type` in its place.